**Refreshing MCP tokens early and sending dynamic headers**

Two Claude Code releases improved how the tool works with MCP servers. So that OAuth tokens are renewed ahead of expiring, version 1.0.110 made their refresh proactive. For MCP servers that need dynamic headers, version 1.0.119 introduced support through a configuration named `headersHelper`.